**Full list of constructor options per toolset class, please, and tell me which ones I can mutate later.**

None can be mutated. In the beta toolsets of the Claude Python and TypeScript SDKs, every option is fixed once the instance is constructed, for both classes.

The computer toolset class takes three: `configs`, `confirm`, and `tool_configs` (`toolConfigs` in TypeScript).

The browser toolset class takes those three and adds `url_policy` (`urlPolicy`), `file_policy` (`filePolicy`), and the state report. Python provides the state report through the `_browser_state` method, while TypeScript uses the `browserState` option. Each option means the same thing in both SDKs, so only the spelling changes between languages.